Pasted at the bottom of every prompt in a pet-adoption service is the source text of a Python class, followed by the words "answer in this shape." The developer wonders whether the Claude API has a proper slot for that description.

It does. Structured outputs make Claude's response follow a JSON schema that travels with the request. In the Anthropic Python SDK, the `client.messages.parse` method takes the schema through its `output_format` parameter, and the value is the Pydantic model class itself:

```python
from pydantic import BaseModel

client = Anthropic()


class AdoptionReply(BaseModel):
    status: str
    pet_name: str


response = client.messages.parse(
    model="claude-opus-5-6",
    max_tokens=1024,
    output_format=AdoptionReply,
    messages=[
        {
            "role": "user",
            "content": "Write an API response: the application for Biscuit was approved.",
        }
    ],
)
```

Here `AdoptionReply` is written bare after `output_format=`, which passes the class. The developer reads Claude's answer from `response.parsed_output`.